**A librarian needs a clear picture for a beginners' class**

For a community workshop on AI tools, librarian Hannah drew a whiteboard sketch with one arrow from "you" to "the computer". Attendees kept asking where their typed words go after that, and her single arrow had no answer. She wanted a ready-made explanation that follows the information step by step.

The Claude Academy video "What does AI know about me?" fits the gap. It traces how information that a person shares with an AI travels, and it organizes that journey around four places where the information can end up. That gives a class a route to follow instead of one vague destination. The video lasts 5 minutes, so Hannah can play it during the session from academy.claude.com/tutorials/what-does-ai-know-about-me and then take questions about each of the four places as the video presents them.